A domain-restricted sharing error, met while linking a Google Cloud project in Claude Platform's Verification Portal, is resolved by your Google Cloud organization admins. Ask them to let the project grant a role to Anthropic's verifier service account, whose name appears in the command. The policy change can need up to 15 minutes to apply; then run the command again. If the policy can allow only whole organizations, request the ID to allow from your Anthropic account team.